# Decision Guide: When Claude Cowork Is Deployed but Not Used

"Deploying the technology is the easy part; getting an organization to actually use it is much harder," says Anthropic's guide "Deploying Claude across your organization." Several of its recommendations for Claude Cowork match specific situations in the early months. Champions, mentioned below, are the early adopters who lead a pilot.

**If people open Claude Cowork and close it again,** you face what the guide calls the cold-start problem: they don't know what to do. Have champions use pre-configured plugins so that the first session delivers value. Someone who types /morning-briefing and receives something useful in ninety seconds comes back tomorrow, the guide says. Anthropic's open-source library offers plugins for sales, legal, finance, marketing, product, HR and more.

**If users only chat,** check whether systems and data sources are connected. Without connections, users stay stuck at Level 0, the chat stage, since connected systems are what make Level 1 possible. Pre-built plugins also become much more useful with real data, such as a critical Salesforce dashboard for a sales plugin.

**If a team has not yet seen the impact,** encourage champions to show it live. The guide expects a legal team to become champions after watching a four-hour contract review finish in forty-five minutes on a real contract that it recognizes.

**If a broader rollout is coming,** check in weekly with the pilot teams. The purpose is not micromanagement. Pilot teams find edge cases quickly, and hearing about them while they are fresh leaves time to act before more users arrive.